**Q: With strict tools on Claude Sonnet 5.6, I pass the result straight into my database insert. My schemas also carry a few custom keywords for our form builder. Any issue?**

There are two, and both apply whichever model you migrate from. First, add code that handles output that fails your schema. This step is on the Claude Sonnet 5.6 migration checklist for anyone who uses structured outputs or strict tools through the Messages API, so give the insert a path for results that don't match.

Second, remove nonstandard keywords from those schemas. If your form builder needs its custom keywords, keep them in your own copy and send the API a version without them. The cleanup covers schemas for structured outputs and schemas for strict tools alike.